`effort_default` sets the default effort level in a model entry on a self-hosted Claude Managed Agents server. Set it whenever you add an entry, for example to use a model newer than the server's release without the provider's model list. If the entry leaves out `effort_default`, the model can inherit the default effort level of an earlier model. Restart your servers after the edit.